**I'm new to Claude Cowork. What actually happens after I type a task and send it?**

Claude first analyzes your request and builds a plan. If the work is complex, it splits the job into subtasks. Any code or shell commands run in an isolated environment on Anthropic's servers. When it makes sense, Claude coordinates several workstreams in parallel. Finally, it delivers the finished outputs to your Cowork session, where you can preview them and download them. You can see what Claude is planning and doing the whole way through, so you can step in and steer or let it run independently.